**Adopting deferred results without breaking callers**

Forty internal applications depend on Rafael's Model Context Protocol (MCP) client wrapper, whose `tools/call` method returns a `CallToolResult`. He fears that supporting servers which answer with a pollable handle means changing that return type and migrating everyone.

SEP-2663 (created 2026-04-27), which defines the MCP Tasks extension, advises that existing code returning a fixed shape need not change its public contract. When a server answers with a `CreateTaskResult`, Rafael's method can drive the polling internally and surface only the final, completed result. The forty applications keep receiving `CallToolResult`.

For a new dashboard team that wants to show progress, he has another option: new implementation surfaces MAY expose the task lifecycle directly to applications able to use it. SEP-2663 is Final and historical, so he checks the current MCP specification too.